A large Claude data export may split its artifact list, the list of links to the user's artifacts, across several ZIP files. Each ZIP file should be unzipped into a folder of its own. The parts may overwrite each other if they are extracted into the same place. The link-list format for artifacts is still rolling out to users.